An auto-parts retailer gave its lead agent two helpers, a fitment checker and a description writer, and they do fine on daily requests. On a bulk pass over the whole catalog, neither one shows up.

The helpers are on the roster, `subagents.predefined_agents`, and in Claude Managed Agents (beta) a workflow doesn't draw on the roster. A workflow is the program an agent writes to run many agents in phases, and its agents come from two places. One is `workflows.predefined_agents`, a list of up to 20 agents already created, written in the same entry forms as the roster. The other is agents the workflow defines itself, which it may do while `workflows.inline_agents` is enabled, as it is by default.

The fix is to list both helpers under `workflows` in the `multiagent_20261001` block too:

```python
"workflows": {"type": "enabled", "predefined_agents": [...]}
```